# Troubleshooting hooks in the Claude Agent SDK

## A hook callback runs for tool calls the main agent never made

**Likely cause:** subagents. An application that sets the `agents` parameter and `allowedTools: ["Agent"]` lets the agent hand isolated subtasks, such as research or review, to subagents working in a fresh context. Programmatic hooks (callbacks passed to `query()`) fire inside those subagents too. Moving the logic into `settings.json` changes nothing here, because filesystem hooks likewise fire in the main agent and in every subagent it spawns.

**Fix:** find out which agent triggered each call. The callback's first argument, the hook input, carries `agent_id` and `agent_type` fields that identify the agent that fired the hook. This Python callback prints them:

```python
async def log_agent(input_data, tool_use_id, context):
    print(
        input_data.get("agent_id"),
        input_data.get("agent_type"),
        input_data.get("tool_name"),
    )
    return {}  # no decision, normal permissions apply
```

Register it in `ClaudeAgentOptions`, importing `HookMatcher` from `claude_agent_sdk`:

```python
hooks={"PreToolUse": [HookMatcher(matcher="Bash", hooks=[log_agent])]}
```

`PreToolUse` is the event that fires before a tool runs, and the `"Bash"` matcher selects Bash calls.

## A hook event from TypeScript code has no Python counterpart

**Likely cause:** the two SDKs do not offer the same event set. The TypeScript SDK supports extra hook events beyond those in Python, among them `SessionStart`, `SessionEnd`, `TeammateIdle`, and `TaskCompleted`. Those four are examples of the difference and may not be all of it.

**Fix:** compare every event that the TypeScript code registers against what the Python SDK supports before porting. Callbacks that depend on one of these additional events need the TypeScript SDK.